**Where do I tell Claude Code about our HTTP deployment MCP server, and what does the entry look like?**

Define it in the project's `.mcp.json`, under `mcpServers`, with `type`, `url`, `headers` and `timeout`. Here is a staging server for a CI/CD setup:

```json
{
  "mcpServers": {
    "deploy-staging": {
      "type": "http",
      "url": "https://deploy.example.com/mcp/staging",
      "headers": { "Authorization": "Bearer ${DEPLOY_STAGING_TOKEN}" },
      "timeout": 600000
    }
  }
}
```

The `timeout` is written in milliseconds, so this value is ten minutes. Add sibling entries for your other environments, such as `deploy-dev` and `deploy-prod`, and give each server its own token variable: `DEPLOY_DEV_TOKEN` for dev, `DEPLOY_STAGING_TOKEN` for staging and `DEPLOY_PROD_TOKEN` for production.